The `claim-chart` skill in the litigation-legal plugin of Anthropic's claude-for-legal repository gives negligence a baseline of 4 elements: duty, breach, causation and damages, citing Restatement (Second) of Torts § 281. State pattern instructions change the formulation in its civil element charts. For California the skill follows CACI No. 400, with negligence per se under CACI 418 when applicable. For New York it uses PJI 2:10, which the skill notes has slightly different language on proximate cause.